A `system_actor` with `service` set to `memory-migration` marks a specific kind of record in the Claude Compliance API Activity Feed: a memory activity caused by Anthropic's bulk migration off the legacy memory experience. The feed began using this actor on September 28, 2026. Until then, the same activities named a `user_actor` for the user who owns the memory. Anthropic did not relabel the activities already recorded, so those older migration entries kept their `user_actor`.